Managing tasks, surfacing project status, collaborating on docs with live data and building forms are four monday.com activities that can take place inside a Claude Cowork conversation. They become possible once a user's monday.com work is brought into that conversation. The listing in the Claude plugin marketplace credits this to the official monday.com plugin for Claude Cowork.